`ip_address_type = "ipv4"` is set on the Application Load Balancer (ALB) in the Claude apps gateway AWS Terraform module (anthropics/claude-code, `examples/gateway/aws/terraform`), and the ALB is internal. The module avoids dual-stack addressing for a specific reason: a dual-stack internal ALB publishes AAAA records in the public range, and the private-network check in the Claude Code CLI's `/login` rejects them.

```hcl
ip_address_type = "ipv4"
```